**Q: What is prompt caching, and how does it save money in Claude Code if writing to the cache costs extra?**

When a request starts with exactly the same tokens as one the server just saw, the state for that shared beginning comes out the same. The server keeps it and only prefills (computes over) whatever comes after. That reuse is prompt caching, as Lydia Hallie's August 14, 2026 Claude Code article describes it. A cache read costs a fraction of the input price, with the exact price differing by model, because the server loads the state instead of computing it. A cache write costs more than normal input, up to 2x, since the server must hold on to the state. The saving comes from frequency: the write happens once per token, and the cheap reads happen on every turn after it.